**Decision guide: does Song Generator fit the task?**

Song Generator is a plugin that MegaScenes offers in the Claude marketplace. The questions below sort requests that suit it from those that do not.

**Is there a recording of the person's own voice, plus accompaniment audio?** If so, the plugin fits. Its listing presents it as a vocal arranger, meaning that it mixes those two inputs and adjusts their levels.

**Is the goal new music or a spoken voice produced from a text prompt?** Then the plugin is the wrong choice. Creating speech or music from a prompt is something its listing explicitly rules out, despite the word "Generator" in the name.

**What does the person receive?** The plugin's skill, `vocal-accompaniment-megascenes`, is intended for cases where someone wants their own vocal recording mixed with accompaniment and the levels adjusted. It directs Claude to produce the finished file with MegaScenes and to hand over the file link. The mix is kept in the person's MegaScenes library.

**Who is behind it?** MegaScenes is the developer, and the marketplace lists its developer tier as Verified. That tier marks plugins from developers whose identity has been verified by Anthropic.

| Request | Fit with Song Generator |
|---|---|
| Mix my sung vocal with my accompaniment audio | Yes |
| Adjust the levels in that mix | Yes |
| Create music from a prompt | No |
| Create speech from a prompt | No |